**How Claude Code permissions match**

Claude Code permissions work by pattern matching, with patterns stored in `.claude/settings.json` or `settings.local.json`. Wildcard syntax can be tricky. A pattern like this one should work but may need exact command matching:

```json
"Bash(atlassian-api:*)"
```

If an allow list isn't respected, check the global file at `~/.claude/settings.json` as well as the local settings files. Choosing "Yes, and don't ask again for similar commands" builds up permissions incrementally.